**Q: Terraform shows `budget.limit.max_list_cost.amount` as "2500" on my deployment. So each session can spend $2,500?**

A: No, "2500" is $25.00. In the `anthropic_beta_deployment` data source of the Anthropic Terraform provider, `budget.limit.max_list_cost.amount` is expressed in minor units of the currency, which means cents for USD. By the same rule, "50" is fifty cents. The value is an integer decimal string with no leading zeros. It is typed as a String rather than a number so that no float rounding is ever applied. The amount is the maximum list cost that each session created from the Claude Managed Agents deployment may accrue.